**Compaction returned no summary on my message thread. What now?**

*New to this. The `compaction` block came back with `content: null`. How do I keep the conversation going?*

You have three ways forward on a Claude API message thread that uses threshold compaction (the beta `compact_20260112` edit):

1. Retry the identical request. If it was a continue request, reuse the same `previous_message_id`.
2. Produce the summary yourself. Avoid this with async tools while a tool call is still running.
3. Send the whole conversation with no `thread` parameter. Such a request accepts `instructions`, which the thread form of the edit does not allow.

Whichever you pick, don't create a new thread from the null block, since that thread would contain none of the conversation.